To learn which features of the Zoom Video SDK for Web are supported and which are not, an application can request two string arrays along with a description of the browser or platform. The supported list is `supportFeatures`, the unsupported list is spelled `unSupportFeatures` with a capital S, and the platform string is `platform`. These fields make up the `SupportFeatures` object returned by `checkFeatureRequirements()`, a static method of the `ZoomVideo` module.

```typescript
const features = ZoomVideo.checkFeatureRequirements(); // SupportFeatures
features.platform;          // string
features.supportFeatures;   // string[]
features.unSupportFeatures; // string[]
```